**Handover memo: what you will see running in our MCP tunnel deployment**

Welcome to the rotation. We use MCP tunnels on Claude Platform, a research preview feature that we had to request access to, so that Anthropic's back end can reach our internal MCP servers.

**The long-running pieces.** Two containers make up the tunnel stack: the proxy, which routes requests to our MCP servers, and cloudflared, which holds the outbound connection. A stack attaches to exactly one tunnel, and it can be replicated across hosts for availability.

**The proxy's two names.** In the container list, look for `mcp-proxy`, which is the image name, the Helm container name and, under Compose, the service name. For configuration, look for `gateway` instead: Helm values start with `gateway.config.*`, and inside the container the file is `/etc/mcp-gateway/config.yaml`.

**The third thing that uses the proxy image.** The `mcp-proxy` image also ships a binary named `setup`, known as the setup component. On Helm it runs as the setup Job, a pre-install hook. In Compose it is the `setup` service, defined as a profile. It runs alongside the stack to provision credentials, and it supplies the `renew-cert` command as well.

**Why it runs for us.** We kept the Helm default, Managed mode:

```yaml
setup:
  enabled: true
```

This is programmatic access. The setup component signs in to the Tunnels API through Workload Identity Federation, fetches the tunnel token for cloudflared, creates a certificate authority (CA) and a server certificate locally, and registers the CA. Nobody on the team copies a long-lived secret by hand. The mode depends on a federation rule carrying the `workspace:manage_tunnels` scope, so leave that rule in place.